A brief, in Claude Academy's AI Fluency for Small Businesses course, is a short set of notes written before opening an AI tool to analyze business data. It covers three things: what you are trying to accomplish, 2–3 observations or patterns that you already know or suspect from looking at the data yourself, and what a useful output would look like, such as a summary, specific trends or a list of anomalies. A clearer brief makes the AI's response easier to evaluate.